# Practice questions: sign-in for MCP servers used with Claude

**A library's MCP server has three tools: `search_catalog` finds books, `list_borrowed_books` shows what a member has checked out, and `reserve_book` sets a book aside. Which can run without sign-in?**
Only `search_catalog`. A tool is safe for anyone on the internet if it reads only public data, changes nothing, and is cheap to run. The other two show personal data or change something. Because a server with no sign-in runs its tools for anyone holding the URL, this server can't skip sign-in entirely.

**Can the library leave just the catalog search open?**
Yes, with lazy authentication, which the Claude app calls **Sign in when needed**. Claude asks for sign-in only when a tool requires it. The setup works only with OAuth, the standard for signing in with individual accounts, and it needs extra code. It is worthwhile only if some users may not have an account yet.

**Could the library use an API key and have Claude send the member's name as a tool input?**
That wouldn't identify members reliably, since anyone with access could ask Claude to act under another person's name. With OAuth, the access token, a temporary secret for one person, tells the server who is asking.

**If a server only needs to keep outsiders away, where does its API key come from?**
The developer generates this long password once, for example in Python:

```python
import secrets

api_key = secrets.token_urlsafe()
```

The key is stored where the MCP server can read it, and whoever sets up the server in the Claude app or Claude Code enters it there.